**Installing an Agent Skill in Claude Code**

Claude Code, Anthropic's coding agent, accepts an Agent Skill as a folder placed in one of two directories. An Agent Skill is a folder of instructions, scripts and resources organized around a SKILL.md file. A personal skill goes in `~/.claude/skills/`, and a project skill goes in `.claude/skills/`.

```
~/.claude/skills/    (personal)
.claude/skills/      (project)
```

Anthropic's guide "Use Skills in Claude Code" covers the topic further.